**Q: Am I right that Claude Code's agents-md plugin keeps file paths and the contents of AGENTS.md out of its telemetry?**

Yes. The rows that the agents-md mod logs hold counts and closed choices only, such as a number of files or one of the four mode names. They carry no path and no file text.

Every row goes through `$.telemetry.log`. The `$.telemetry` noun belongs to the telemetry plugin, another mod built into Claude Code, so the rows exist only where that plugin does. Where the telemetry plugin is not seated, the calls find no noun and are dropped without a trace, and nothing else about agents-md changes.